The tres-rollup-rules skill in the TRES Finance plugin for Claude Code measures what an existing rollup rule actually did by counting the rollups, the aggregated entries, that the rule produced. The query filters sub-transactions by rollup type and by the rule's id:

```
subTransaction(type_In: ["rollup","rollup_fee"], typeId: "<rule_id>")
```

The skill treats a rule as ineffective only when two conditions hold together: the rule has produced about nothing, and it matches about nothing now.